**Do the compaction thinking rules apply to my application?**

Two things must both be true. First, your application returns thinking blocks to a Claude model with preserved thinking, like claude-opus-5-5. Second, it retains some turns after a compaction block, after a summary your code wrote, or after a cut. Otherwise the rules can be ignored. In the Claude API's compaction beta (`compact-2026-09-04`), turns end up after the block either because you excluded recent ones from the compaction request or because they came in during background summarization. Both kinds are called kept turns.